A sales manager has inherited a territory list far longer than his reps can research by hand. They keep asking him which companies to call first.

Anthropic's sales team describes an approach in the on-demand webinar "How Anthropic's sales team run their week with Cowork." According to Anthropic, an overnight Claude Cowork workflow scored 4,000 accounts so that account executives (AEs) knew where to focus. The account-scoring routine ships an interactive dashboard, and reps prospect from that dashboard. It is one of three workflows that Travis Bryant and Brittney Tong of Anthropic show in the session, alongside a daily briefing and a Friday forecast, so the manager can watch it there.